**User Experience practices (plugin-dev, mcp-integration)**

"User Experience" is a set of integration best practices in the mcp-integration tool-usage guide of Anthropic's plugin-dev toolkit for Claude Code. It advises plugin commands to announce a Model Context Protocol (MCP) call before making it and to show progress afterwards:

```markdown
Steps:
1. Inform user: "Searching Asana tasks..."
2. Call mcp__plugin_asana_asana__asana_search_tasks
3. Show progress: "Found 15 tasks, analyzing..."
4. Present results
```

For long operations, the guide adds an up-front warning, smaller steps with incremental updates, and a final summary.